Five design principles are meant to guide teams toward successful AI agent implementations. A team should begin with something simple and scale it intelligently, select a model suited to the job, and keep the design modular. It should also add capabilities through Agent Skills (modular capability packages that an agent uses when needed) and make its systems observable, so that they explain themselves. Anthropic lists these under the heading "Agent design best practices" in its guide "Building effective AI agents."